**Q: How does Coinversa Pulse know who the "good" traders are? Does it just show prices with a label on top?**

It goes further than price. By the account in its Claude marketplace listing, Coinversa Pulse tracks every wallet on Hyperliquid and sorts traders into groups according to their track record. The groups range from smart money and whales at one end to what the listing calls "exit liquidity" at the other. The stated aim is that you can see "who is positioned where, not just the price." In practice, that means you can ask Claude how traders with a strong record are positioned in a market, because the plugin has already grouped wallets by past results.